**Q: Why does the privilege-log-review skill lean toward over-marking documents as privileged?**

Because one mistake can be undone and the other can't. The privilege-log-review skill in the litigation-legal plugin of Anthropic's claude-for-legal repository compares the two errors to doors. Under-marking waives privilege, which the skill calls a one-way door. Over-marking gets corrected by the attorney in review, which makes it a two-way door. The instruction that follows is "Prefer the recoverable error." In practice, when a call is uncertain, Claude is told to keep the privilege designation and add a ⚠️ flag so that the attorney makes the decision.